**Removing a departed employee before their account is linked**

Suppose that a person leaves the agency while their Claude for Government account is still active and has not been linked to its SCIM directory entry. An Owner deactivates the account first, and the directory then sends its request again. For people who remain, the resend waits until linking has happened. The reason is that deactivation, deletion, and email-change requests from the directory are all refused for an active, unlinked account, with a 409 error.